**I assumed that passing a raw JSON schema through `jsonSchemaOutputFormat()` in the Claude TypeScript SDK sends it to the API exactly as written. Is that right?**

Only if you ask for it. For structured outputs, the feature that makes Claude's response follow your JSON schema, `jsonSchemaOutputFormat()` transforms the schema by default, applying the same transformation as `zodOutputFormat()`, the SDK's Zod-based helper. To have the schema go out untouched, supply `{ transform: false }` as the second argument:

```typescript
import { jsonSchemaOutputFormat } from "@anthropic-ai/sdk/helpers/json-schema";

const format = jsonSchemaOutputFormat(
  {
    type: "object",
    properties: { name: { type: "string" } },
    required: ["name"],
    additionalProperties: false
  } as const,
  { transform: false }
);
```

Use `format` as `output_config.format` in `client.messages.parse()`. Check an unchanged schema against the API's rules first: each object needs `additionalProperties: false`, and unsupported features return a 400 error.